Claude's ICD-10 connector covers the two International Classification of Diseases, 10th Revision code sets used in the United States healthcare system. ICD-10-CM (Clinical Modification) is for diagnosis coding; it was authorized by the World Health Organization (WHO) and developed by the CDC's National Center for Health Statistics (NCHS). ICD-10-PCS (Procedure Coding System) is for inpatient procedure coding and was developed by CMS. Both are HIPAA-mandated standards that became effective October 1, 2015, and both are updated annually.